**One of our Zoom meeting UUIDs starts with a slash. Running it through `encodeURIComponent` once should make it safe for the URL, shouldn't it?**

Once is not enough. Zoom meeting UUIDs that begin with `/` or contain `//` must be double URL-encoded in REST API paths, as the Zoom plugin's `build-zoom-rest-api-app` skill (anthropics/knowledge-work-plugins) warns. Take its example UUID, `/abc==`. A single pass gives `%2Fabc%3D%3D`, while the form to use is the double-encoded `%252Fabc%253D%253D`.

In JavaScript, apply the function twice:

```javascript
const uuid = '/abc==';
const encoded = encodeURIComponent(encodeURIComponent(uuid));
const url = `https://api.zoom.us/v2/meetings/${encoded}`;
```

The rule applies when either condition is met, a leading slash or two consecutive slashes inside the UUID.